"Carry on from card 400," types the developer of a flashcard app into a deck-building run that stopped after spending its allowance. The API answers with a 400, and rephrasing the message changes nothing.

The run is a Claude Managed Agents session paused with `stop_reason: budget_reached`. At the cap, a `user.message` or any other event that starts new work is rejected with a 400 that names the accepted settle events, the ones that resolve work already in progress: `user.tool_confirmation`, `user.tool_result`, `user.custom_tool_result` and `user.interrupt`. None of those restarts the session either.

Only an update to the session's budget does. The developer can change the cap to a value strictly greater than the list cost consumed so far, or remove it with `budget: null`, which is permanent. After either update the deck-building resumes automatically, with no follow-up message.